# Reported, Missing, and Derived Figures in the alts-brief Skill

The alts-brief skill in Anthropic's Claude for Financial Advisors plugin builds briefs on alternative investments from figures that platforms such as iCapital, Addepar and CAIS report. Its instructions to Claude treat each kind of figure differently. NAV below means net asset value, and IRR means internal rate of return.

| Kind of figure | Treatment |
| :-- | :-- |
| Actual reported by a platform | Reported as the platform gave it |
| Missing value | Marked "not available" or "— pending [source]", never guessed |
| Zero | Kept distinct from "not reported" |
| Empty result | Accepted as an answer, not a gap to fill |
| Future NAV or projected IRR | Never estimated |
| Metric recalculated under new assumptions | Out of scope |

The middle rows deal with absent data. The ban on fabrication names five categories: commitment amounts, NAVs, call/distribution history, fund names, and performance metrics. None may be invented to complete a brief.

The last two rows deal with numbers Claude would have to produce itself. Forecasting is excluded outright, since the skill reports only actuals and does not look forward. Hypothetical performance is excluded because the metrics are the platform's own computed figures, and re-deriving them under other assumptions yields a number that no system will stand behind. When an advisor asks "what will NAV be next quarter" or "Recalculate IRR assuming a higher exit multiple," Claude is to say plainly that this is out of scope and offer what the record does show.